A purchasing planner learns about low stock only the morning after shelves empty, so she asks a developer how warnings could arrive sooner. He points to illustrative serverless code in Anthropic's Code Modernization Playbook, a Python3 AWS Lambda `lambda_handler`.

The function loops over `event['Records']`, parses each body with `json.loads(record['body'])` and updates stock in DynamoDB:

```python
response = inventory_table.update_item(
  Key={
    'store_id': transaction['store_id'],
    'product_id': transaction['product_id']
  },
  UpdateExpression="SET qty_on_hand = qty_on_hand + :qty_change",
  ExpressionAttributeValues={
    ':qty_change': Decimal(str(transaction['quantity_change']))
  }
)
```

Then it checks the new quantity:

```python
if response['Attributes']['qty_on_hand'] <= response['Attributes']['reorder_point']:
    send_reorder_alert(response['Attributes'])
```

When quantity on hand falls to or below the reorder point, the alert goes out immediately instead of waiting for a nightly batch. If an exception occurs, the handler logs it with `logger.error` and re-raises it with `raise`.